A product engineer at a small hardware startup has started using Claude for design notes and wonders whether the same assistant could help her look through existing inventions before she files anything. Browsing the Claude marketplace on claude.com, she finds Clerq MCP, a plugin listed there with an "Add to Claude" link.

The listing's tagline reads "AI-powered patent retrieval and analysis capabilities." Its longer description says the Clerq MCP provides semantic patent retrieval and analysis for workflows driven by a large language model (LLM). Semantic here refers to searching by meaning. So the plugin is aimed at two jobs she cares about: finding relevant patents and analyzing them, inside an LLM-driven workflow. Her next step is to use the "Add to Claude" link on the Clerq MCP page.